`tres-explorer-tx-to-ledger` belongs to the TRES Finance plugin, the official TRES Finance plugin for Claude Code. The skill adds a transaction found on a blockchain explorer to the TRES Finance ledger. It accepts either of two inputs, an explorer URL or a transaction hash, and parses the on-chain data for that transaction into a structured ledger entry.